Ines manages IT for an architecture firm whose project folders and site-visit schedules live in Google Drive and Google Calendar. Staff want Claude to consult them from Slack, and she must decide which Google account it should use.

For Google Workspace (Drive, Calendar, Docs), the recommended Claude Tag pattern is a virtual user created for the agent, such as `claude@yourcompany.example.com`. Ines shares with that user the folders and calendars Claude needs and uses it for the connector, the credential that Claude holds for the tool.

A colleague suggests a GCP service-account key with domain-wide delegation (DWD) instead. That route carries a warning: the delegation must be restricted to that single subject and to the minimum OAuth scopes. Without those limits, DWD can impersonate any user in the firm's domain.